**The `"default"`, `"manual"`, `"acceptEdits"` and `"plan"` values of `permissions.defaultMode`**

`"default"`, as a value of Claude Code's `permissions.defaultMode` setting, runs file reads inside your working directories and some other actions without asking. `"manual"` is an alias for `"default"`. `"acceptEdits"` goes further and also runs file edits and common filesystem commands such as `mkdir` and `mv` without asking. `"plan"` selects plan mode, in which Claude Code reads and plans. Each value sets the permission mode for new sessions.